A production supervisor opens the plant's shared folder and finds three months of daily files from the shop-floor systems. She also suspects that one scheduled export quietly stopped updating a while ago. She wants last month's numbers joined without being misled by old data.

The data-consolidate skill in the Claude for Manufacturing plugin, which joins a plant's exports and connector data into one dataset, covers both problems. If an export is stale by weeks and nobody noticed, the skill tells Claude to make the freshness check loud and put it at the top, never in a footnote. Each source's timestamp and coverage window are reported before anything is joined.

For a folder holding months of daily files, the skill tells Claude to offer the latest file or a date range. Reading everything is never the default, so the supervisor picks the range that covers last month.